**A scheduled job already re-downloads the signing keys for Claude Managed Agents grants. Is that all the key maintenance my authorization server needs?**

That covers one of two triggers. Anthropic rotates the keys that sign workload authorization grants, the short-lived JWTs that identify an agent to your token endpoint (in beta and available by request). Keep your regular refresh, and add a second one: refresh the key set whenever a grant's header carries a `kid` (key ID) that you don't recognize.

The on-demand refresh follows the same rule as any other key fetch. Do it only after the grant's `iss` matches a customer issuer URL that you stored, and get the keys from the `jwks_uri` in that issuer's `/.well-known/openid-configuration`.